**Q: I planned to reuse my Anthropic API key for the AWS version of the create-credential call. Same bearer header, right?**

The Claude Platform on AWS example doesn't use an Anthropic API key. Creating a Managed Agents vault credential (beta) there is authenticated with AWS SigV4 signing, AWS's scheme for signing requests with your AWS credentials. In curl, three options handle it:

```bash
--aws-sigv4 "aws:amz:$AWS_REGION:aws-external-anthropic" \
--user "$AWS_ACCESS_KEY_ID:$AWS_SECRET_ACCESS_KEY" \
-H "x-amz-security-token: $AWS_SESSION_TOKEN" \
```

The `--aws-sigv4` value ends with `aws-external-anthropic` and includes your region, `--user` supplies the access key ID and secret access key joined by a colon, and the `x-amz-security-token` header carries the session token. Add these to a POST to `https://aws-external-anthropic.$AWS_REGION.api.aws/v1/vaults/$VAULT_ID/credentials`.